**Q: An AI transcription bot for Zoom should be a quick setup with RTMS, shouldn't it?**

Not according to the partner-built Zoom plugin for Claude. Its guide "Retrieve Meeting Details and Subscribe to Events" rates RTMS, Zoom's real-time media connection for bots, as high in setup complexity. RTMS is still the guide's pick for AI transcription and recording bots, with very low latency and meeting-specific scope.

The plugin skills chain as `zoom-rest-api` → `rtms`: get the meeting, wait for the webhook, then connect to RTMS. The guide's example handles the middle step this way, where `connectToRTMS` opens the RTMS WebSocket:

```javascript
if (event === 'meeting.rtms_started') {
  const { rtmsSessionID, meetingUUID } = payload.object;
  connectToRTMS(rtmsSessionID, meetingUUID);
}
```